A Claude Enterprise admin may want to know whether spend and usage shifted after model routing was switched on, how many chats and members rely on it, and which models end up handling those chats. Anthropic put those figures on a new page in Analytics, described in its December 14, 2026 announcement, so admins can see how the Auto model router is working for their organization.